**Does an organization setting affect access to async tools?**

*I thought the model was the only requirement. A teammate says an account-level setting can rule the feature out. Which one?*

HIPAA readiness. Async tools on the Messages API aren't available to an organization with HIPAA readiness enabled, even on a supported model such as `claude-opus-5-6`. A request from that organization returns a 400 error when it includes the wait tool (`wait_20261101`), a running result (a `tool_result` with `status: "running"`), or a late result (any result sent for a call after its first one).

Declaring the wait tool is enough to cause the error, so leave it out of `tools` and answer each call once with its final result. For Zero Data Retention, consult the feature eligibility table on the API and data retention docs page.